**What takes a session and checks out the repository**

Registering with Anthropic, taking a Claude Code session, and checking out that session's repository are jobs done by one pod, VM, or container in a self-hosted Agent Proxy setup. Started on demand, it holds the single-use secret that its `spawn-runner` hook receives; otherwise it holds the environment secret, the credential used for registration. This part of the setup is called the runner.